**The Federation rule picker**

The **Federation rule** picker appears during MCP tunnel creation in the Claude Console after you turn on **Set up programmatic access**, a toggle that is off by default. In the picker, select an existing rule with the `workspace:manage_tunnels` scope, or click **Create federation rule** to make one inline. Only roles that can manage federation rules see the toggle. Other roles get a notice, and their tunnel stack uses the manual flow. MCP tunnels are in research preview on Claude Platform.